Ben, a QA tester, arrowed down a list of elements to an old logo and pressed Delete. The headline vanished instead.

He was in the list of layers in Claude Design's properties panel. Layers are the text, shapes, and images in a design. In that list, Delete, Backspace, and Cmd+X (Ctrl+X on Windows) act on whatever is selected on the canvas, which might not be the row he moved to. Cmd+Z (Ctrl+Z on Windows) undoes the mistake, and the safe habit is to press Return (Enter on Windows) on the row first.

The list's keys work like this:

- Up and Down arrows move between rows.
- Right arrow expands a row, then moves inside it.
- Left arrow collapses a row, then moves out.
- Return or Space selects that layer on the canvas.
- Return again on a text layer edits it.